A regional sales director travels with only an iPad. At his desk he asks Claude about pipeline numbers from inside Excel, but on the train the same helper will not run in the tablet app, and he assumes something is wrong with his account.

The cause is the platform. The Claude for Excel add-in does not run on Excel on iPad. It requires SharedRuntime support, and iPad does not provide that support.

To use the add-in he needs one of the supported versions: Excel on the web, Excel on Windows with a Microsoft 365 subscription at build 16.0.13127.20296 or later, or Excel on Mac at version 16.46 or later and build 21011600 or later, on macOS 13.3 or later. Switching to an Android device would not help, since Excel on Android is unsupported too.